Genealogy hobbyists using a family tree matching site can expand a box titled "why these two records may be the same person". On Claude Opus 5.6 the box comes up empty, although the PHP code finds reasoning blocks in the response and the final verdict prints normally.

Nothing is broken; the thinking text has to be requested. The `display` key inside the Anthropic PHP SDK's `thinking:` array is an opt-in. Without it, Claude Fable 5/5.1/5.2, Mythos 5/5.1/5.2, Opus 4.7+ and Sonnet 5+ use the omitted default, which leaves `$block->thinking` empty. Adding `'display' => 'summarized'` returns the thinking text in summarized form, which is what the box should show:

```php
$message = $client->messages->create(
    model: 'claude-opus-5-6',
    maxTokens: 16000,
    thinking: ['type' => 'adaptive', 'display' => 'summarized'],
    messages: [['role' => 'user', 'content' => $recordPair]],
);
```